Zoom restructures its documentation from time to time, so a changelog address that once worked may come back with a 404 or point somewhere else. An agent that hits this while upgrading a Zoom Meeting SDK or Video SDK project is told to search the web for "zoom sdk changelog" or "zoom developer changelog" and locate the page that way. This fallback is written for LLMs and agents in the SDK Upgrade Guide, part of the partner-built Zoom plugin in the anthropics/knowledge-work-plugins repository.